An HTTP 403 response from `POST /v1/organizations/workspaces/{workspace_id}/members` in the Claude API can carry an error code that is listed for this endpoint. Code that adds Workspace members with Create Workspace Member finds that code by checking `error.details.error_code` in the body of the response. The endpoint-specific code paired with status 403 is `sandbox_egress_restricted`.